**Got `model_request_failed_error` right after enabling `oauth_exchange`. Where do I look? Self-hosted Claude Managed Agents.**

Search the server log for a line that contains `credential supplier failed`. With `oauth_exchange`, the server gets short-lived model gateway tokens by calling your assertion callback and then your OAuth token endpoint. If either one fails, the turn ends with a `session.error` event of type `model_request_failed_error`, and the reason for the failure is on that log line.

Only the turn ends. The session stays usable, so you don't have to create a new one: fix the callback or the token endpoint, then continue in the same session.